**The agent toolset and mounted memory stores**

The standard agent toolset is what a Claude Managed Agents agent uses to read and write a mounted memory store, the beta feature for text documents that persist across sessions. Enable the toolset when creating the agent. Writes under a store's mount path are persisted back to the store and stay in sync across sessions that share it, although self-hosted sandboxes propagate changes only at a sync. Writes anywhere else under `/mnt/memory/` fail, because the sandbox mounts that parent directory read-only. Amazon Bedrock uses service-run memory tools in place of a mount.